Martin, a civil engineer, has asked Claude every retirement question he can think of. What bothers him is the set of questions he does not know enough to ask.

A follow-up prompt aimed at those blind spots is the fix. Claude Opus 5.5 reasons across finance and tax and will surface points a user never raised, so Martin can push it with:

```
What would a financial planner flag about this plan that I haven't asked about?
```

Examples of what Opus 5.5 may bring up include a narrow window for Roth conversions opened by a tax bracket transition, or an order of withdrawals that saves money over decades. The question does not turn Claude into a licensed advisor: its analysis is based on the documents Martin supplied, and he should review any strategy with a fee-only financial planner or CPA before making changes.